# Worked example: labeling immune cell clusters with totalVI output

Suppose a CITE-seq dataset of RNA and surface proteins has been modeled with totalVI and clustered with Leiden, and the clusters still need cell type names. The totalVI reference in the scvi-tools skill of Anthropic's Bio-Research plugin uses RNA and protein markers together for this job.

The protein values used here are denoised ones. According to the reference's troubleshooting table, noisy protein signal means background was not removed, and `get_normalized_expression` with denoising resolves it. The same table advises specifying `batch_key` when batch effects persist.

Begin by viewing five proteins on the UMAP, one subplot each. A protein's position in the name list gives its column in the denoised matrix.

```python
proteins_to_plot = ["CD3", "CD4", "CD8", "CD19", "CD14"]

fig, axes = plt.subplots(1, len(proteins_to_plot), figsize=(4*len(proteins_to_plot), 4))
for ax, protein in zip(axes, proteins_to_plot):
    idx = adata.uns["protein_names"].index(protein)
    sc.pl.umap(adata, color=adata.obsm["protein_denoised"][:, idx],
               ax=ax, title=protein, show=False)
```

Then put numbers on the picture by printing each cluster's mean for any protein whose name contains one of those five strings.

```python
for i, protein in enumerate(adata.uns["protein_names"]):
    if any(m in protein for m in ['CD3', 'CD4', 'CD8', 'CD19', 'CD14']):
        print(f"{protein}: cluster means")
        for cluster in adata.obs['leiden'].unique():
            mask = adata.obs['leiden'] == cluster
            mean_expr = adata.obsm["protein_denoised"][mask, i].mean()
            print(f"  Cluster {cluster}: {mean_expr:.2f}")
```

The gene markers supply the RNA evidence for the same decision.

```python
rna_markers = {
    'T cells': ['CD3D', 'CD3E'],
    'CD4 T': ['CD4'],
    'CD8 T': ['CD8A', 'CD8B'],
    'B cells': ['CD19', 'MS4A1'],
    'Monocytes': ['CD14', 'LYZ']
}
```